**Doesn't a Claude response always have exactly one text block?**

*My code has always assumed that the reply from the Claude Messages API is a single piece of text. I just added tools. Can I keep that assumption?*

No. A single text block is what you get from a simple text-only response. Once you pass a `tools` parameter and Claude decides to use a tool, it can return an assistant message with multiple blocks in its `content` list. Those blocks carry both text and tool usage information, meaning the details of which tool Claude wants called. Code that expects one text block will miss the tool request, so treat `response.content` as a list that may hold several blocks of different kinds.